**Q: What do I get back from `/financial-statements`?**

The financial-statements skill in Anthropic's finance plugin specifies five outputs. You get a formatted income statement with comparisons, a key metrics summary, a material variance listing with investigation flags, suggested follow-up questions for unexplained variances, and an offer to drill into any specific variance with `/flux`. The material variance listing covers all variances large enough to require investigation. It is a table with six columns: line item, dollar variance, percentage variance, direction, preliminary driver (if known) and action. The skill assists with financial statement workflows but does not provide financial advice, and qualified financial professionals should review all statements before use in reporting or filings.